**How to Reach a First Result with Windsor.ai for Local Business**

These steps use Windsor.ai for Local Business, a Claude marketplace plugin, to go from setup to published review replies.

1. **Sign in.** The `local-business-get-started` skill handles setup and is aimed at getting you to a first answer. It covers signing in to the Windsor.ai MCP server. The plugin's connector, Windsor Local Business, points at `mcp.windsor.ai`.

2. **Connect your accounts.** The same skill connects your Google Business Profile locations and the business's social accounts, such as Instagram, TikTok and its Facebook Page.

3. **Run a location report.** Enter `/local-report` for a view of the last 30 days. For each location it covers Google Business Profile views on Search and Maps, calls, direction requests, website clicks, top search keywords, new reviews and unanswered reviews.

4. **Run a social report.** Enter `/social-report` for the last 30 days of organic activity on Instagram, Facebook Pages, LinkedIn Pages, Threads, TikTok and YouTube. The best posts on each platform are part of that report.

5. **Answer open reviews.** If the location report shows unanswered reviews, run `/review-replies`. The command looks for Google Business Profile reviews that have no owner reply and writes a draft for them. Publishing happens after you approve.

6. **Keep the profile current.** Beyond review replies, the plugin can publish local posts and update hours, holiday hours, services and photos. These changes also wait for your approval.